The onboarding handbook at a translation agency tells new engineers that checking what the glossary-matching service spends on Claude means filing a ticket with the operations lead. An engineer who joined in July 2025 with the Developer role in the Claude Console wondered whether the ticket was really required.

The handbook described the earlier permissions. Before June 23, 2025, the Developer role allowed access to the Console's Usage page but not the Cost page. On June 23, 2025, Anthropic gave users with the Developer role access to the Cost page as well. The engineer could open it at `https://console.anthropic.com/settings/cost` with the existing role, next to the Usage page at `https://console.anthropic.com/settings/usage`. No role change was needed, and the ticket step could come out of the handbook.